**Q: What decides the color of an action button in the Claude Agent SDK email-agent demo? If the agent leaves the style out, I figured it goes neutral gray.**

It goes blue. The `ActionButton` component in the demo's Actions Specification (v2) picks its classes from the action's `style` field and falls back to `primary` when no style is set:

```typescript
const styleClass = {
  primary: "bg-blue-600 hover:bg-blue-700 text-white",
  secondary: "bg-gray-200 hover:bg-gray-300 text-gray-800",
  danger: "bg-red-600 hover:bg-red-700 text-white"
}[action.style || "primary"];
```

A `primary` action is blue, a `secondary` action is gray and a `danger` action is red. To get gray, the action must say `style: "secondary"` explicitly. The same goes for red: a destructive action with no `style` looks like an ordinary blue one, so set `danger` on it.